**A signed `compaction` block on later requests**

The signed `compaction` block is the summary that Claude returns from an on-demand compaction request (Messages API, beta header `compact-2026-09-04`, select models). It contains readable summary text and a signature, and the application places it first in `messages` in place of the messages it summarizes. Producing the block is a billed summarization call. Sending it back afterward adds no compaction cost, whether it rides on one later request or on many. Those later requests still need the beta header and the block exactly as it was returned.